**Do I need to list `managed-agents-2026-04-01` under `betas` on my Bedrock agent resource myself?**

No, that value is always sent. On the Anthropic Terraform provider's `anthropic_beta_bedrock_agent` resource, the optional `betas` argument is a list of strings to send in the `anthropic-beta` header on top of two things: `managed-agents-2026-04-01` and whatever is in the provider's own `betas` setting.

Editing the list is a light operation. When `betas` is the only thing that changes, the resource is updated in place. If the API stops accepting one of the values you listed, correct the list and then run:

```
terraform apply -refresh=false
```